**Q: If I deny `Bash(*)` rather than `Bash` in Claude Code, Claude still sees the tool and only gets blocked when it tries a command, correct?**

Not correct. In Claude Code permission rules, `Bash(*)` is equivalent to `Bash`, and each matches all Bash commands. Written as a deny rule, either form removes the Bash tool from Claude's context. These two settings therefore have the same effect:

```json
{ "permissions": { "deny": ["Bash"] } }
```

```json
{ "permissions": { "deny": ["Bash(*)"] } }
```

The behavior you described belongs to scoped rules. A deny rule like `Bash(rm *)` leaves the Bash tool available to Claude and blocks only the matching calls when Claude attempts them.